**Keeping proxies from closing an idle MCP event stream**

Load balancers in front of a server and egress proxies in front of a client often drop a connection that has been idle for 60 to 100 seconds. A long-lived Model Context Protocol push subscription opened with `events/stream` can cross such intermediaries. SEP-3415, the Events extension proposal created 2026-10-05, says that both sides SHOULD hold the keepalive interval under the idle timeout of any intermediary known to them. That interval is `heartbeatMs`, which the client suggests and the server grants.